Volunteers at a pet-adoption marketplace take turns skimming agent transcripts, hoping to spot sessions that went wrong. The agents run on self-hosted Claude Managed Agents, and the lead developer wants a model to do that reading. Before proposing the change, she needs to tell her manager which model would be involved.

Risk detection is the feature of self-hosted Claude Managed Agents that reviews sessions, and the model behind it is Claude Haiku 5.5. Every review is a call to Claude Haiku 5.5, so that is the model to name in her proposal and to base a cost estimate on. For its rates on the Claude API, she can consult the Model pricing page. The calls travel through her server's inference provider, which is also the party that bills for them.